Getting a 400 while creating an outcome-driven Claude Managed Agents session is a reason to check two things in the seed events: whether the outcome event is missing its `rubric`, and whether the list contains a second outcome event. Either one triggers that status. The valid pattern is one create request whose `initial_events` array carries a single `user.define_outcome` with a `rubric`, which replaces creating the session and then sending the event separately.